**Finding the right file in the Kubernetes agent gateway**

To see how agent pods are managed or how the standby pool is kept in Anthropic's claude-cookbooks Kubernetes example for the Claude Agent SDK, open `gateway/k8s.py`. Relaying server-sent events (SSE) is done in `gateway/proxy.py`. Routing and reaping belong to the FastAPI app in `gateway/main.py`. The gateway's dependencies and image build are described by the `requirements.txt` and `Dockerfile` beside those files. For the proxy that carries agent traffic to the Anthropic API, the nginx configuration `nginx.conf` and a separate `Dockerfile` are in `egress-proxy/`.